**Tracing Inference hooks setup changes in the compliance feed**

To see when an organization first configured Inference hooks or later edited them, query the Claude Compliance API for one type, since creation and updates share the name `inference_hooks_config_updated`:

```
GET /v1/compliance/activities?activity_types[]=inference_hooks_config_updated
```

Removal of the organization's configuration is logged separately as `inference_hooks_config_deleted`. Generating a secret for signing requests has its own type too, named `inference_hooks_signing_secret_generated`.